**If the application hosting my Claude Code SDK session goes away, background commands get shut down now, right?**

Right, with one more condition. Since Claude Code 2.1.333, SDK sessions end background commands, monitors and wakeups once two things are true: the host is gone, and no subagent is running. If you don't want this cleanup, opt out with this setting:

```bash
CLAUDE_CODE_PRINT_BG_WAIT_CEILING_MS=0
```

One more change came in the same changelog entry: stream-json output adds `keep_alive` lines. If you have code that reads that output line by line, expect those lines to appear in it from 2.1.333 on.